A Claude Fable 5.2 orchestrator at `high` effort with Claude Sonnet 5.5 subagents gave up quality to save money on Anthropic's internal defect-search benchmark on Claude Managed Agents. Compared with Claude Fable 5.2 alone at `low`, it scored 3.2 points of mean F1 lower for 54% less. Against `medium` it was 4.3 points lower for 56% less, and against `high` it was 7.5 points lower for 71% less. These Claude Fable 5.2 runs preceded the model's release.